How much of a streamed response is held back on Claude Sonnet 5.6 and Claude Opus 5.6? One part is: the summary of the reasoning, which the Claude API sends after the reasoning in its block has ended. An app doesn't need special handling for late delivery of everything else, since the rest of the response streams normally, and that includes progress updates. The delayed piece is the thinking summary that `display: "summarized"` places in a block's `thinking` field.